Because Zoom's security review wants its OWASP headers on all responses, a Zoom App built with Express can set them in one place. The headers `Strict-Transport-Security`, `X-Content-Type-Options`, `Content-Security-Policy` and `Referrer-Policy` are each written with `res.setHeader(...)` before `next()` passes the request on:

```javascript
app.use((req, res, next) => {
  res.setHeader('Strict-Transport-Security', 'max-age=31536000');
  res.setHeader('X-Content-Type-Options', 'nosniff');
  res.setHeader('Content-Security-Policy',
    "frame-ancestors 'self' zoom.us *.zoom.us"
  );
  res.setHeader('Referrer-Policy', 'same-origin');
  next();
});
```

This `app.use` middleware is the approach shown in the Zoom Apps security guide of the partner-built Zoom plugin.